**Designing a way to browse context from an MCP server**

A developer building an AI application has several options for letting people reach the data that a connected server offers. Users might browse it like folders in a tree or list, narrow it down by searching and filtering, or select one or many items by hand or in bulk. The application might instead include context automatically or suggest it, using heuristics or AI selection. Pickers that show a preview and integrations with existing file browsers or data explorers are possible as well. All of these are optional interaction patterns for Model Context Protocol (MCP) resources, the read-only context that servers provide.